# Stale versus declined: two different things

The `customer-inquiry-intake` skill in the Claude for Manufacturing plugin keeps a quiet customer separate from a decision not to bid on a request for quote (RFQ).

| | Stale | Declined |
|---|---|---|
| Kind of change | Visibility only, never status | A value of `bid_decision_state` on the intake form |
| Who produces it | The skill surfaces it | Only an estimator; the form records who and when |
| Trigger | A configurable interval passes with no customer reply | The estimator's decision |
| Relation to the other | Never cancels, declines, closes or no-bids the inquiry | An inquiry already declined is never surfaced as stale |

**What stale delivers.** The inquiry comes back into view with its provisional recommendation and still-open questions attached, so that the estimator either quotes it with exclusions or drops it deliberately. It stays open, with the score and questions intact.

**When stale applies.** The interval is `MFG_RFQ_STALE_DAYS` if that is set, otherwise the *RFQ stale after* line of the plant profile, otherwise 5 business days. That last figure has to be described as the default and not as plant-set. Because of the fallback, inquiries at an unconfigured plant still go stale.

**Why the skill cannot decline.** It emits the form with `bid_decision_state: draft` every time, and `confirmed` and `declined` are reserved for the estimator. A form that reached the `quote-build` skill already confirmed by the skill that wrote it would not be an approval gate at all.

**Why the check is mandatory.** The skill describes step 7, which folds in answers and surfaces stale inquiries, as not optional. It states that silently aging out is the single most common way an RFQ joins the unbid book, the number that it exists to reduce.